**Error -32601 from an MCP App export button**

*My export works in one place in Claude, but elsewhere the same button gives code `-32601`, `Method not found`. Did I misspell something?*

That error from `app.downloadFile` means Claude doesn't offer downloads where this view appears. A view is one rendered instance of your MCP App's UI, and downloads aren't available everywhere a view can appear. Check `app.getHostCapabilities()?.downloadFile` before sending the request, each time a view starts and after `app.connect()` resolves:

```ts
import { App } from "@modelcontextprotocol/ext-apps";

const app = new App({ name: "Shopping list", version: "1.0.0" });
await app.connect();

if (!app.getHostCapabilities()?.downloadFile) {
  document.querySelector("#export")?.remove();
}
```

This TypeScript removes a `<button id="export">` where downloads are unavailable. In that case, offer the content another way, such as text that the user can copy.